**Q: If I paste only half of a rule into `/regulatory-legal:policy-redraft`, Claude just fills in the rest from what it knows, right?**

A: No. When the rule text is partial or ambiguous, the policy-redraft skill in Anthropic's claude-for-legal repository tells Claude to apply the "no silent supplement" rule from the regulatory-legal plugin's CLAUDE.md file. Under that rule, Claude is to lay out four options for you: paste the full text, point at the primary source, run a web search with a verify tag on what comes back, or stop. It is then supposed to wait for your choice before going further with the redraft.